# The Anthropic SDK for Ruby: An Overview

Ruby applications reach the Claude API through the Anthropic SDK for Ruby. An SDK, or software development kit, is a library that lets a program use a service through the objects and methods of its own language. With this one, Ruby code creates a client object and calls methods on it to talk to Claude.

## Distribution

Ruby libraries are packaged as gems, and RubyGems is the registry where they are published. The Anthropic SDK for Ruby appears there under the name `anthropic`. That name has a history: @alexrudall built the first Anthropic Ruby SDK and donated the `anthropic` gem name to the project. The project thanks @alexrudall for the name, for feedback, and for paving the way with that earlier SDK.

## Runtime requirement

The minimum supported Ruby version is 3.2.0. Ruby 3.2.0 itself qualifies, as do later versions, while an application on an older Ruby falls outside the SDK's requirement.

## Licensing

The Apache License, Version 2.0 governs the project. The SDK previously used the MIT License, and two kinds of material stay under it:

- versions released before the change from the MIT License, and
- third-party contributions merged before that change.

A description of the SDK as simply "Apache 2.0" therefore leaves something out. Earlier releases and earlier outside contributions keep their MIT terms even though the project as a whole is now Apache-licensed.